A virtual assistant named Dana looks after several Etsy shops and wants to know how much of the holiday routine one Claude add-on can handle, from choosing a season to tidying up afterward.

Seasonal Planner for Etsy, a plugin in the Claude marketplace, includes five skills, each meant for one kind of request:

- `seasonal-calendar` shows which holidays to prepare for now and next.
- `season-keywords` finds Etsy keywords for a holiday or season that fit a product.
- `season-tag-plan` plans and applies seasonal tags for one holiday.
- `schedule-season-change` sets tag changes for a chosen day, or shows and cancels scheduled ones.
- `after-season-cleanup` finds listings with leftover holiday tags and swaps the tags back.

Dana can match each stage of her routine to one of these five names.